**Who calls Microsoft Graph for Claude Desktop on 3P**

When Claude reads a user's mail or files through Anthropic's hosted service, the user's device is not what calls Microsoft Graph. Anthropic's connector service makes those calls for the signed-in user, reaching `graph.microsoft.com` from Anthropic's infrastructure, so devices need no egress to Graph. Sign-in is the desktop's job: Claude Desktop authenticates using an app registration that the organization sets up in its own Microsoft Entra tenant. This division of work between a customer-created registration and an Anthropic-run service describes the remote Microsoft 365 connector.